**Q: My Claude Code mod registers `/tally`. Where does the output come from, and should I prepend the mod's name to the message myself?**

The output comes from a `command.run` hook, and you don't need to add the name, because Claude Code puts the plugin's name in front of the command's text. A hook is an event handler in the mod's JavaScript or TypeScript file. This one returns an object whose `text` is printed in the transcript:

```javascript
on('command.run', { command: 'tally' }, async () => {
  return { text: 'Claude has made ' + calls + ' tool calls since this mod loaded' }
})
```

It answers the command itself and never calls `next`, the function that would pass the event on. With a plugin named `first-mod` and its counter `calls` at 2, the transcript shows `first-mod: Claude has made 2 tool calls since this mod loaded`. Use Claude Code v2.1.287 or later.